The compaction trigger in the Claude beta Messages API is by default an input-token trigger, set at 150,000 tokens unless configured otherwise. Compaction is the server-side operation that summarizes a context being closed. While an input-token trigger is in effect, every `compaction` entry in `usage.iterations` closes a context that had reached at least the threshold. The closed context can be larger than the threshold, exceeding it by the final iteration's output and tool results.